**Q: When an agent isn't sure exactly what access it needs, should it ask OpenShell for a slightly wider rule to be safe?**

No. NVIDIA OpenShell's policy advisor guide (v0.1.2) tells the agent to explain its uncertainty in `intent_summary`, the proposal's text field describing its purpose, instead of widening the rule. Several related norms keep proposals narrow. The agent should not propose wildcard hosts such as `**` or `*.com`. It should not propose `access: full` to fix a single denied REST request. Paths must not include query strings, tokens, credentials or secret values. The guide's stated goal is the smallest proposal that allows the user's current task.